Deep into a long debugging session, a data engineer named Wen needs a change to his Claude Code settings. He has been quitting to edit the file by hand, because the last time he asked for the change from inside a session, it consumed a large share of the room left for the conversation.

The `/update-config` command in the Claude Code terminal became much lighter in version 2.1.326, released on November 16, 2026. It went from using 93,000 tokens of context to about 13,000. The same release made a rejected settings edit quote only the changed settings.

Both improvements were reported for Claude Code 2.1.326, with the token figure applying to the terminal. Wen can check his version with `claude --version`, then type this in the session instead of leaving it:

```text
/update-config
```